**What does `nested: bypass` actually skip in Claude Approvals? I thought it only affected policy files in subfolders.**

It reaches into its own file too. When a rule marked `nested: bypass` has a `verdict` and applies to a changed file, Claude Approvals bypasses two groups of rules: the `overwrite` rules in the same policy file as the bypass rule, and all rules in the policy files below it.

Both preconditions matter. The rule needs a `verdict` key, and it has to apply, meaning that its `paths` match the file, its `mode` is `enforce`, and its `if` condition is true or absent. Before adding one to `.claude/approvals.yml`, review the `overwrite` rules beside it as well as the policy files in subdirectories.